**Model IDs on `bedrock-mantle`**

A wedding-planning app keeps its model name in a configuration file, and a developer setting up the AWS deployment is unsure what string belongs there for Claude Opus 5.5. In Claude in Amazon Bedrock, which serves the Messages API on the `bedrock-mantle` endpoint, model IDs begin with the provider prefix `anthropic.`. Claude Opus 5.5 is therefore `anthropic.claude-opus-5-5`, and Claude Haiku 4.5 is `anthropic.claude-haiku-4-5`. The prefixed ID goes in the `model` field, and the request body has the same shape as on the Claude API. Claude Opus 5.5's access criteria are under Amazon Bedrock model access in the AWS console. In TypeScript:

```typescript
import { AnthropicBedrockMantle } from "@anthropic-ai/bedrock-sdk";

const client = new AnthropicBedrockMantle({ awsRegion: "us-east-1" });

const message = await client.messages.create({
  model: "anthropic.claude-opus-5-5",
  max_tokens: 1024,
  messages: [{ role: "user", content: "Hello, Claude" }]
});
```